Each supplier on an owner's buy list gets its own purchase order. At the top sit the PO number, the date, a delivery date requested according to lead time, and the ship-to and bill-to details. Every line item shows SKU, description, quantity, pack or unit of measure, unit price and extended price. A subtotal, expected freight and total follow, along with the owner's terms, payment method and contact. This is the structure Claude follows under the inventory-planner skill in Anthropic's Small Business plugin.